**Customer fixed their bucket, region still says `failed`. Need a brand-new bucket?**

No new bucket is needed. In the Google-managed data controls of the Claude API (beta, header `google-managed-data-controls-2026-09-01`), which set a user profile's customer-owned Cloud Storage bucket per region for Claude on Google Cloud's Agent Platform, a `failed` storage status means the region stopped retrying verification before the bucket passed. To restart verification, send the region a bucket again by updating the controls. Resending the very same bucket is allowed. Before you resend, check the region's `failed_checks` to confirm that the customer addressed each check the last reported attempt failed.